**Q: Does the claude-agent-sdk-python repo ship its own slash command for committing, or do contributors write commits some other way?**

It has one. Anthropic's `anthropics/claude-agent-sdk-python` repository on GitHub, home of the Claude Agent SDK for Python, contains a custom Claude Code slash command stored at `.claude/commands/commit.md`. The file is Markdown that opens with frontmatter, a block of settings between two `---` lines, and the description set there reads "Create a git commit":

```
description: Create a git commit
```

Below the frontmatter, the file holds the instructions for Claude: a Context part that gathers the repository's git state and a task part asking for one commit.